A surprisingly large Claude Code bill on an API key nearly always comes from a very long session that nobody cleared, since every earlier message is resent on each turn. No usage cap stops API key users, whether the key comes from Console, Bedrock, Vertex or Microsoft Foundry, so watching spend is up to them. The Console or cloud-provider dashboard is one place to look. Inside the session, the command that reports tokens and dollars used under API billing is `/cost`.